# Task 3 and Task 4 Compared: Inputs and Deliverables in Initiating Coverage

Two middle stages of the initiating-coverage skill, part of the equity-research plugin in Anthropic's financial-services repository, share a structure. Task 3 (Valuation Analysis) and Task 4 (Chart Generation) both refuse to start without earlier work, and both restrict what Claude hands back.

**What each needs.** Task 3 depends on one predecessor, the Task 2 financial model, from which it draws revenue and EBITDA projections, terminal-year metrics and five years of projected free cash flow, with unlevered FCF feeding the discounted cash flow (DCF) analysis. Task 4 depends on four inputs: the Task 1 research document (9 charts), the Task 2 model with all 6 tabs (8 charts), the Task 3 valuation tabs added to that model (6 charts) and external data access (2 charts).

**What happens when inputs are missing.** For Task 3, Claude is told to halt at once, report that Task 2 must come first, and create no placeholder valuations. For Task 4, Claude is told to halt, name whichever of Tasks 1-3 remain unfinished, and neither invent placeholder charts nor drop charts because data is absent.

**What each delivers.** Task 3 produces one markdown file, `[Company]_Valuation_Analysis_[Date].md`, and adds four tabs (DCF, sensitivity analysis, comparable companies, valuation summary) to the existing `[Company]_Financial_Model_[Date].xlsx`. Task 4, guided by `references/task4-chart-generation.md`, produces 25-35 professional charts as PNG or JPG files at 300 DPI, with 25 as the floor and low-quality or placeholder images barred. They arrive in a single archive, `[Company]_Charts_[Date].zip`, named in the pattern `chart_01_description.png` and accompanied by `chart_index.txt`.

**What neither allows.** Completion summaries and extra documents are forbidden in both tasks, and Task 4 additionally forbids separate chart lists.